**Is putting each agent on its own subnet enough isolation to start with?**

No, not according to Anthropic's guide "Zero Trust for AI agents." Even at Foundation, the lowest of its three capability tiers, the primary boundary is identity-based isolation of agent workloads. Each workload is given a cryptographic identity, and every service takes connections only from the callers it explicitly names. Unnecessary east-west traffic, the lateral traffic between workloads, is blocked as well. Network segmentation stays in the design, but as a backstop. The guide's reasoning is that an attacker who reaches a segment boundary will pivot through it if the services on the far side accept any caller from that network.